**Auto-connect** (`oauth.autoConnect`) makes Claude Desktop 20.10192.0 or later try the Windows-account sign-in to a managed MCP server at two moments: when the app starts, and when an access token expires with no refresh token. After a try fails, Claude Desktop waits before the next one, for up to four hours. A declined try can appear as a failed sign-in in the identity provider's log.